A coding agent on Claude Sonnet 5.5 that receives clearly specified tickets needs different settings from one that tackles difficult or lengthy jobs. The first begins at `medium` and the second moves to `high`, and multistep tool use follows the same split. In agentic coding, give the model its largest possible output limit, 128,000 tokens, and stream the response. In the Messages API, the output limit is `max_tokens`, and the level of token spending is the effort parameter, `output_config.effort`.